Bonusly is a plugin listed in the Claude plugin marketplace on claude.com. Its listing marks it as Anthropic verified and describes what it contains as "Bonusly recognition, rewards, and reporting tools for Claude Code." The plugin therefore covers three areas of Bonusly functionality, namely recognition, rewards and reporting, and Claude Code is the product that those tools are provided for.